**Q: Do I need to work out an exact timestamp to schedule a single future run from the Claude Code CLI?**

No, describe the time in natural language after `/schedule`. That creates a one-off cloud scheduled task (research preview), meaning a task that runs a single time in the cloud. Two examples:

```text
/schedule tomorrow at 9am, summarize yesterday's merged PRs
```

```text
/schedule in 2 weeks, open a cleanup PR that removes the feature flag
```

Claude resolves a phrase like "tomorrow at 9am" or "in 2 weeks" against the current time. It then confirms the absolute timestamp before saving the task.